**A recipe assistant that can run shell commands**

While reviewing the agent behind a meal-kit app, a developer noticed it could run shell commands and search the web, although its only job is to scan ingredient files for allergens. Her stopgap was a line in the system prompt asking it to leave those abilities alone.

Claude Managed Agents (beta) handles this in configuration. The agent toolset, `agent_toolset_20260401`, is the bundle of built-in tools, and all eight start switched on. Setting `default_config.enabled` to `false` turns them all off, and each entry in `configs` brings one tool back by name. In Python:

```python
tools = [
    {
        "type": "agent_toolset_20260401",
        "default_config": {"enabled": False},
        "configs": [
            {"name": "read", "enabled": True},
            {"name": "grep", "enabled": True},
        ],
    },
]
```

The Java and PHP SDKs spell the setting `defaultConfig.enabled`, and C# and Go use `DefaultConfig.Enabled`.